**Who is responsible for validating results from an nf-core skill run**

Verifying analysis results and making sure the computing environment meets pipeline requirements both fall to the user. Production use carries a condition as well: appropriate validation for the particular use case has to come first, since the stated purposes are education and research. These terms appear in the disclaimer of the nextflow-development skill, the nf-core pipeline skill of the bio-research plugin in Anthropic's knowledge-work-plugins repository.